Claude Tag is used in a Slack group DM (a direct message conversation among several people) in two steps, as described in Anthropic's Claude changelog on October 2, 2026. First, the user adds Claude as one of the people at the time the group DM is created. Second, the user mentions @Claude along with the request, for instance asking for an offsite agenda.